Don't plan on returning to claude.ai later to look up the value of an admin key you just created for a Claude Enterprise organization. The complete value appears a single time, at creation, so move it into a secrets manager immediately. The string to copy begins with `sk-ant-api01-`, and it is the secret of your new Enterprise Admin API key.